# Code Review: Moving a Case Lookup to Claude Platform on AWS

A teammate ported a shell script to Claude Platform on AWS. The script calls the beta Get Review Case endpoint, which reads one compliance review case (a record of messages that Anthropic flagged and sent to the organization to review). The submitted draft:

```bash
curl https://aws-external-anthropic.$AWS_REGION.api.aws/v1/compliance/review/cases/$CASE_ID \
    -H 'anthropic-version: 2026-10-21' \
    -H "Authorization: Bearer $ANTHROPIC_API_KEY"
# A 404 means the case does not exist.
```

**Comment 1, on the URL.** The host `aws-external-anthropic.$AWS_REGION.api.aws` and the path are right, and so is the version header. `$CASE_ID` fills the `case_id` path parameter, a string of the form `rvc_...`.

**Comment 2, on authentication.** The bearer header was carried over from the `api.anthropic.com` form of the request. The AWS form uses curl's `--aws-sigv4` option with the value `aws:amz:$AWS_REGION:aws-external-anthropic`, passes the access key ID and secret through `--user`, and sends the session token in `x-amz-security-token`.

**Comment 3, on a missing header.** The AWS request also sends `anthropic-workspace-id`, and the draft omits it.

**Comment 4, on the note about 404.** The note claims too much. This endpoint answers with the same 404 when the case doesn't exist, when the API key can't reach it, and when Anthropic hasn't sent it, so the script has no way to tell which occurred.

The revised version:

```bash
curl https://aws-external-anthropic.$AWS_REGION.api.aws/v1/compliance/review/cases/$CASE_ID \
    -H 'anthropic-version: 2026-10-21' \
    --aws-sigv4 "aws:amz:$AWS_REGION:aws-external-anthropic" \
    --user "$AWS_ACCESS_KEY_ID:$AWS_SECRET_ACCESS_KEY" \
    -H "x-amz-security-token: $AWS_SESSION_TOKEN" \
    -H "anthropic-workspace-id: $ANTHROPIC_AWS_WORKSPACE_ID"
# A 404 means: nonexistent, unreachable, or not sent by Anthropic.
```